**`/claude-for-msft-365-install:export-data`**

This command runs the export scripts that ship in the `claude-for-msft-365-install` plugin for macOS and Windows:

```
/claude-for-msft-365-install:export-data
```

The scripts export a user's Claude for M365 data. They are read-only: they read Office's storage and write only to the folder you name. Run with no arguments, they report what was found and copy nothing. Office on the web, on either platform, and new Outlook on Windows are not covered. Users there should save their own skills, transcripts, Instructions and Writing style text.